**Writing a stdio MCP server. Any way for it to tell that Claude Code launched it, and for which session?**

Read two environment variables. Starting with Claude Code 2.1.154 (May 28, 2026), stdio MCP server subprocesses received `CLAUDECODE=1` and `CLAUDE_CODE_SESSION_ID` in their environment. The first marks the process as started by Claude Code, and the second carries the session ID. The change was stated for stdio servers, the kind that Claude Code runs as a subprocess. A follow-up matters if you handle resumed sessions: version 2.1.163 (June 4, 2026) made stdio MCP servers receive the same `CLAUDE_CODE_SESSION_ID` as hooks and Bash when a session is started with `--resume`.